**Card selection on a workspace's Data retention page**

The card selected on a workspace's Data retention page in the Claude Console decides whether it keeps using its Enterprise Frontier Safeguards (EFS) bucket. EFS is in beta. Choosing any card other than **Enterprise Frontier Safeguards** and saving takes your customer-owned Amazon S3 bucket off that workspace. One card has an added default effect: **Anthropic managed** turns Anthropic Human Review back on. Repeat the change in every workspace that uses the bucket you are retiring.